**Proving access works before the handoff**

The infrastructure team at a car-wash chain has prepared an EKS pod for another team's membership chatbot. They want evidence that the pod can sign in to the Claude API, and they would rather not write any SDK code to get it.

With Workload Identity Federation (WIF), a pod exchanges its projected service-account token for an access token, and curl can perform that exchange directly. Run this inside the pod, where the Pod spec has set the five environment variables:

```bash
JWT=$(cat "$ANTHROPIC_IDENTITY_TOKEN_FILE")

curl -sS https://api.anthropic.com/v1/oauth/token \
  -H "content-type: application/json" \
  -d @- <<JSON
{
  "grant_type": "urn:ietf:params:oauth:grant-type:jwt-bearer",
  "assertion": "$JWT",
  "federation_rule_id": "$ANTHROPIC_FEDERATION_RULE_ID",
  "organization_id": "$ANTHROPIC_ORGANIZATION_ID",
  "service_account_id": "$ANTHROPIC_SERVICE_ACCOUNT_ID",
  "workspace_id": "$ANTHROPIC_WORKSPACE_ID"
}
JSON
```

The file's contents travel as `assertion`. An `access_token` in the reply is the evidence the team wanted.